Two conditions apply to developers who want Claude Managed Agents to review past sessions and reorganize saved memory. Access has to be requested, and the capability is gated behind the `dreaming-2026-04-21` beta header. Anthropic stated both in its May 6, 2026 changelog entry for the feature, which is named dreaming and was offered as a research preview.